# Questions About Reading `ant auth status`

`ant auth status` is the command in Anthropic's `ant` CLI that reports on Claude API credentials. Two values in its output, `Config dir` and `expires`, each solve a specific problem.

**What does the command tell me?**
It names the credential source and the profile that won. Treat it as information only: a script should not read its exit code as a sign of health.

**Why would I need `Config dir`?**
An Anthropic SDK sometimes overlooks the login saved by `ant auth login`, or uses an earlier one, and you see a 401 or a credential error. Assigning the `Config dir` value to `ANTHROPIC_CONFIG_DIR` makes the SDK read the folder that `ant` uses.

**When do the folders differ?**
On Linux and macOS it happens when `XDG_CONFIG_HOME` is set. The CLI then works in `$XDG_CONFIG_HOME/anthropic`, whereas the SDKs for Python, Java, Ruby and PHP go to `~/.config/anthropic/`. On Windows it affects the PHP SDK before version 1.11.0.

**What is `expires` good for?**
It matters when you use Claude Code with the Bash sandbox enabled. An OAuth login relies on a short-lived token, and a call made inside the sandbox has no way to save a renewed one, which may leave you signing in again. When the `expires` time has passed, enter this first:

```
! ant models list
```

In Claude Code, `!` runs the command outside the sandbox.